When Windows C++ code pulls in the Zoom Meeting SDK's participants control header, `meeting_service_components/meeting_participants_ctrl_interface.h`, another SDK header has to appear above it or the build produces errors. That ordering rule comes from the `zoom-meeting-sdk-windows` skill of the partner-built Zoom plugin. The header that goes first is the audio interface, `meeting_service_components/meeting_audio_interface.h`:

```cpp
#include <meeting_service_components/meeting_audio_interface.h>  // BEFORE participants!
#include <meeting_service_components/meeting_participants_ctrl_interface.h>
```